**Q: I heard Claude beat a lab's manual gene picking for a cilia screen. Is that proven?**

Not as reported. When Anthropic wrote the case up, the lab was still testing whether Claude's picks beat its spreadsheet.

The case appears in the Claude Academy course AI Fluency for Scientists (beta). A university lab had to choose genes for a screen on primary cilia, the antenna-like structures on cells. One focused screen can cost upwards of $20,000, so labs test only a limited list. The usual method is to go through the literature and add candidates to a spreadsheet one at a time. This lab gave Claude the target and asked what should be studied. Its setup went further than a chat, since Claude worked from a map of how molecules relate to each other.